**Model or effort: which setting to change**

To decide between a larger model and a higher effort level after a miss, a Claude Code user whose context was already clear can sort the failure into one of two kinds. A shortfall in knowledge calls for the bigger model, while a shortfall in diligence calls for more effort. The split is meant only to suggest where to start. Starting from the defaults is the recommended norm, with neither setting needing attention most of the time. The heuristic belongs to Lydia Hallie of the Claude Code team, who published it on July 7, 2026.